**`tool_use` and `end_turn`: the stop reasons that an async tool loop processes**

`tool_use` and `end_turn` are the two `stop_reason` values that Anthropic's Python example of an async tool loop processes further. Any other value on a Claude Messages API response, such as `max_tokens`, ends the loop:

```python
if response.stop_reason not in ("tool_use", "end_turn"):
    print(f"Claude stopped early: {response.stop_reason}")
    return
```

The `return` comes before the response is stored, so that response never enters `messages`. Its `text` blocks have already been printed by then.